Setting up a skills/plugin repository for reviews is one task that the Qodo Standards plugin in the Claude marketplace has a skill for, and mapping review skills to target repositories is another. Both belong to the broader work of discovering, configuring and managing Qodo Review Standards, carried out with managed tools reached through either MCP or the CLI. The skill listed for these tasks is `qodo-manage-standards`.